# Worked Example: A Three-Task Feature with Claude Code Agent Teams

A developer has enabled agent teams, an experimental Claude Code feature that is disabled until `CLAUDE_CODE_EXPERIMENTAL_AGENT_TEAMS=1` is set. She asks the lead (her main session) for two teammates, named backend and frontend. Both have the Task tools, so they share a task list. Agents lacking those tools would coordinate through messages instead.

**Setup.** The lead creates three tasks, each of which moves through pending, in progress and completed:

| Task | Depends on |
| :- | :- |
| A: add the endpoint | nothing |
| B: build the form | nothing |
| C: write integration tests | A and B |

Task C shows as blocked. She or the lead could still assign it now, but she leaves it unassigned and tells the lead to give A to backend and B to frontend.

**A quality gate fires.** She has a `TaskCompleted` hook, which runs when a task is being marked complete. When backend tries to close A, her check fails and the hook exits with code 2, which prevents completion and sends feedback. After a fix, A completes. Two sibling hooks use the same exit code: `TaskCreated` blocks a task's creation, and `TeammateIdle` keeps a teammate working when it is about to go idle. Both also send feedback.

**The dependency clears.** Once frontend completes B, Claude Code unblocks C with no action from her. Frontend has just finished a task, so it self-claims C as the next unassigned, unblocked item.

**Wrapping up.** Backend has nothing left, so she types:

```text
Ask the backend teammate to shut down
```

The lead sends a shutdown request. Backend approves it and exits gracefully, though it could have rejected the request with an explanation.